Every email, Google, or Apple sign-in needs a texted code once two-step verification by text message is on for a Claude account, and that holds in Claude Desktop, Claude Mobile, and the Claude Console as well. Sign-ins that go through an organization's single sign-on (SSO) aren't asked for one. When the code is required, the user types it and clicks "Continue" on a screen titled "Confirm it's you."